Five steps take a set of live deals from first entry to a finished workbook: record each deal's details (Deal Setup), follow its milestones (Milestone Tracking), keep a running task list (Action Items), summarize for the team meeting (Weekly Deal Review), and produce the deliverables (Output). This five-step sequence is the workflow that Anthropic's investment-banking plugin, in the anthropics/financial-services GitHub repository, defines for its deal-tracker skill.